**New admin here. I'd like every developer to get our internal search MCP server in Claude Code automatically, but I don't want to wipe out the servers they've set up themselves. What's the right tool?**

Use the `managedMcpServers` managed setting. It hands a set of remote MCP servers to every user without taking exclusive control of MCP, so developers keep whatever they added and get your servers on top. `managed-mcp.json` is the wrong fit here, because under it the servers users configure in Claude Code don't load.

```json
{
  "managedMcpServers": {
    "search": {
      "type": "http",
      "url": "https://search.example.com/mcp"
    }
  }
}
```

The setting requires Claude Code v2.1.259 or later. Older clients ignore the key, so those users won't receive the server.